The pre-delivery quality checklist of the vendor-agreement-review skill, part of the commercial-legal plugin in Anthropic's claude-for-legal repository, opens with two items about the basis of the review. First, the team's playbook at `~/.claude/plugins/config/claude-for-legal/commercial-legal/CLAUDE.md` must have been loaded and quoted, rather than generic market positions. Second, the deal-breaker must have been checked first. Both boxes are confirmed before the review is delivered.